Copies made from Claude's public Explore page don't include saved data, and the original artifact still belongs to the person who made it. An artifact is something created by describing it to Claude. Anthropic states that it hasn't verified everything these artifacts do, so it tells users to check what an artifact can access before they connect their accounts.